Portfolio mode of `modernize-assess`, in the code-modernization plugin for Claude Code, uses the Workflow tool when it is available. Claude first lists the subdirectories, because the workflow script has no filesystem access, then tells the user the count (30 systems means 30 agents) and launches one survey agent per system:

```
Workflow({
  name: "code-modernization:modernize-portfolio-assess",
  args: { parentDir: "<parent-dir>", systems: ["<sub1>", "<sub2>", ...] }
})
```

If the tool does not recognize the name, Claude passes `scriptPath: "${CLAUDE_PLUGIN_ROOT}/workflows/portfolio-assess.js"` instead. With no Workflow tool at all, Claude collects the same row for each system itself.